**A pairing session on caching a chat history (Claude Messages API, Python, `claude-opus-5-6`)**

*Nadia:* My cooking assistant resends the whole conversation each turn. I added `cache_control` to every user message so that it would all be cached.

*Tomas:* Two markers are enough. Each one is a cache breakpoint, the point where a cached prefix ends. Put one on the long system prompt block and one on the final text block of the newest user message. Older turns stay unmarked.

*Nadia:* My newest message sometimes has two blocks.

*Tomas:* Mark only the last:

```python
response = client.messages.create(
    model="claude-opus-5-6",
    max_tokens=1024,
    system=[
        {
            "type": "text",
            "text": "...long system prompt",
            "cache_control": {"type": "ephemeral"},
        }
    ],
    messages=[
        {"role": "user", "content": "How do I start a risotto?"},
        {"role": "assistant", "content": "Toast the rice in butter first."},
        {
            "role": "user",
            "content": [
                {"type": "text", "text": "That worked."},
                {
                    "type": "text",
                    "text": "When does the stock go in?",
                    "cache_control": {"type": "ephemeral"},
                },
            ],
        },
    ],
)
print(response.usage.model_dump_json())
```

*Nadia:* Are the unmarked turns still read from the cache?

*Tomas:* Yes. A request within 5 minutes reads blocks that were marked on an earlier turn and refreshes their lifetime. The `print` line shows it. `cache_read_input_tokens` covers the conversation up to the previous turn, `cache_creation_input_tokens` covers the new assistant and user turns, and `input_tokens` is minimal.

*Nadia:* People walk away to cook for twenty minutes. Should I send pre-warm requests in between?

*Tomas:* The default cache lasts 5 minutes, so keeping it warm takes a pre-warm at least that often. For gaps like yours, the 1-hour cache duration is the recommended option.